**Submitting many Claude requests together in Python**

A gym chain collects member comments all month and wants each one labeled by topic. Its developer has a pile of independent prompts and wants to hand them over as a group rather than one call at a time.

Batch processing fits, and the Anthropic Python SDK exposes it under `client.messages.batches`. The `create()` method takes a `requests` array. Each item carries a `custom_id`, which identifies that request, and `params`, which are the same as those of a standard Messages API request:

```python
from anthropic import Anthropic

client = Anthropic()

client.messages.batches.create(
    requests=[
        {
            "custom_id": "comment-101",
            "params": {
                "model": "claude-opus-5-6",
                "max_tokens": 1024,
                "messages": [{"role": "user", "content": "Label the topic: The showers are cold."}],
            },
        },
        {
            "custom_id": "comment-102",
            "params": {
                "model": "claude-opus-5-6",
                "max_tokens": 1024,
                "messages": [{"role": "user", "content": "Label the topic: Great spin class."}],
            },
        },
    ]
)
```

Existing `model`, `max_tokens` and `messages` values move inside `params` unchanged.